Handed a single token by the AWS administrator, the maintainer of a crossword-clue generator in Python would rather change two settings than swap client classes. The standard `Anthropic` SDK client can reach Claude in Amazon Bedrock on `bedrock-mantle` that way. Set `base_url` to `https://bedrock-mantle.{region}.api.aws/anthropic`, leaving off `/v1/messages`, and pass the Bedrock bearer token as `api_key`:

```python
import os
from anthropic import Anthropic

client = Anthropic(
    base_url="https://bedrock-mantle.us-east-1.api.aws/anthropic",
    api_key=os.environ["AWS_BEARER_TOKEN_BEDROCK"],
)
```

Ruby uses the same two names. TypeScript spells them `baseURL` and `apiKey`, while PHP's `Anthropic\Client` takes `baseUrl` and `apiKey`. This setup authenticates with bearer tokens only and cannot sign requests with SigV4, the AWS signature scheme; that calls for `AnthropicBedrockMantle` in Python.